# Troubleshooting: The Claude API Returns a Stop Reason and Doesn't Switch Models

**Symptom.** An application sends a request to Claude Sonnet 5.6 or Sonnet 5.5 through the Claude API. A safety classifier (an automated check that runs on every request) flags it. The call comes back as a 200 response with a stop reason, and no other model answers. The developer expected the behavior seen in Claude Code or Claude Desktop, where a flagged request of that kind is re-run on another Sonnet model.

**Cause.** Model switching works differently on the Claude API. In Claude Code, Claude Desktop and the other Claude products that offer these two models, automatic model switching is on by default. On the API it is inactive by default, and a 200 response with a stop reason is what Sonnet 5.6 and Sonnet 5.5 return for a flagged request as long as no fallbacks are configured.

**Fix.** Opt into fallbacks and configure them; the developer documentation has the details. A fallback is the other model that handles a request after it is flagged. Until that setup is done, have the application read the stop reason, because the 200 status alone doesn't show that the request was answered in full.

**If another model family is involved.** Don't assume that Sonnet 5.6 and Sonnet 5.5 behavior describes Claude Opus or Claude Fable models. Anthropic builds safeguards to match each model's capabilities, and the Help Center covers those families in "Why Claude switched models in your conversation with Opus models" and "Why Claude switched models in your conversation with Fable models".